A neighborhood garden coordinator has an idea for a small page that shows who has which plot and when watering shifts happen. She wants something the other gardeners can open from a link, and she would rather describe it to Claude than learn to run a website.

The Claude marketplace lists a plugin called Spacefast for this kind of goal. Its tagline is "Build and share your AI work". According to its listing, Spacefast turns an idea into something shareable, and it names four kinds of result: a website, a dashboard, a report, or a small web tool. Her plot schedule could take the form of a dashboard or a small web tool. To start, she opens the Spacefast page at claude.com/marketplace/plugins/spacefast and uses its "Add to Claude" link.